An operations lead keeps an internal list of every add-on his team uses with Claude, with the exact name of each action the add-on makes available. A colleague has asked for one that supplies company logos and colors, and he needs the entry filled in.

The plugin is Brandfetch, and its Claude marketplace listing shows six tools:

```
brand_search
build_logo_urls
enrich_transaction
get_asset_base64
get_brand
get_brand_context
```

Three of the names begin with `get_`, and the other three are `brand_search`, `build_logo_urls` and `enrich_transaction`. The listing gives the names without describing each tool separately. It describes the plugin as a whole instead: Brandfetch pulls a brand's logos, colors, fonts, and voice into the conversation so Claude can generate decks, emails, and assets that match the company. He can record the six names as written alongside that summary.